**Q: How do I tell Claude that my TypeScript MCP server can take files? Is it a flag on each tool?**

Anthropic's sample advertises it in the server's capabilities. When you construct the low-level `Server` from `@modelcontextprotocol/server` (the sample ran on 2.4.0), add the experimental File Uploads and Downloads extension under `extensions`, keyed by its identifier, with an empty `upload` object:

```ts
const server = new Server(
  { name: "example", version: "1.0.0" },
  { capabilities: { tools: {}, extensions: { "io.modelcontextprotocol/files": { upload: {} } } } }
);
```

Advertising is one requirement among several. The server also has to serve MCP revision 2026-07-28 over Streamable HTTP, and users must add the connector from the Connectors Directory. Expect breaking changes to the extension.